Marisol teaches an evening programming class, and the lab's Windows laptops have no Git tooling installed. She wants her students to try Claude Code, Anthropic's agentic coding tool for the terminal, and she remembers that it once needed a Unix-style shell on Windows. She wonders whether she has to install one on twenty machines first.

She does not, provided the laptops run Claude Code 2.1.120 or later. That release removed the requirement for Git for Windows, also called Git Bash. When Git Bash is absent, Claude Code uses PowerShell as its shell tool, the tool through which it runs commands. Her students can use the recommended Windows installer from PowerShell:

```powershell
irm https://claude.ai/install.ps1 | iex
```

They then move to a project directory and run `claude`. The PowerShell fallback described for 2.1.120 applies to machines where Git Bash is missing.